A computer science lecturer wants a current industry example showing students several checking methods stacked together, and he expects someone to object that this must be slow. Datadog's Temper, reported on claude.com on July 21, 2026, fits. Agents write specifications (specs), and every spec must pass four independent layers before Temper's kernel will load it.

Symbolic reasoning proves that each guard is satisfiable and each invariant is inductive. Exhaustive state exploration visits every reachable state. Deterministic simulation runs the actual production code path with seeded fault injection. Randomized property testing runs about a thousand pseudorandom action sequences.

On speed, he can tell students that the whole cascade runs in well under a second on a small spec. The condition "small" belongs with that figure.